**Q: Python SDK. A Claude stream stops short and raises no exception. How do I detect it?**

After the `stream.text_stream` loop, read the final message. A `stop_reason` of `None` means the Messages API stream ended early. Raise your own exception there, and catch it alongside API errors and dropped connections so all three reach the same resume logic:

```python
import anthropic
import httpx2

class Interrupted(Exception):
    """An error this script raises itself."""

client = anthropic.Anthropic()
question = "Explain what a load balancer does."
partial = ""
try:
    with client.messages.stream(
        model="claude-opus-5-5",
        max_tokens=1024,
        messages=[{"role": "user", "content": question}],
    ) as stream:
        for text in stream.text_stream:
            partial += text
        final = stream.get_final_message()
        if final.stop_reason is None:
            raise Interrupted("ended early")
except (anthropic.APIError, httpx2.TransportError, Interrupted) as error:
    ...  # resume from partial
```

`httpx2` installs with SDK version 1.0 and later; earlier versions use `httpx`. Resuming from the saved text works for text only, on Claude 4.6 and later models.